**Q: Customer linked us last month, now wants a higher cap. Where do I point them?**

Send them to the Linked platforms page in their Claude Console: https://platform.claude.com/keys/linked-platforms. With Linked billing (a beta feature of Claude Platform OAuth in which the customer's Claude organization pays for your app's usage), the customer-facing controls sit on Anthropic's pages rather than in your product. That covers approving your app, setting any spend cap for it, and unlinking it. The spend cap is the amount in US dollars that your app can bill that customer each month. Once the customer has approved your app, Linked platforms is where they change that cap or unlink the app, using a member with the Admin or Billing role.